**Q: Any git-style stats in Edit results? Additions, deletions, repo name?**

Look for `gitDiff`. In the Claude Agent SDK for Python, the `Edit` tool's output can carry this git diff summary for the edited file, but it's optional and may be None, so check before reading it.

When present, it has `filename`, a `status` of either `"modified"` or `"added"`, the integer counts `additions`, `deletions` and `changes`, and a `patch` string. Its `repository` key gives the GitHub owner/repo when that is available and can otherwise be None.

```python
def log_git_summary(output: dict) -> None:
    diff = output.get("gitDiff")
    if diff:
        print(diff["filename"], diff["status"])
        print(diff["additions"], diff["deletions"], diff.get("repository"))
```